Installers using a solar-panel support app ask things like "why did this roof underperform last week?" Answering takes a monitoring vendor's server, whose tool returns an output chart, plus a separate weather-history server. The developer currently makes two Claude calls and glues the answers together.

One call is enough with the MCP connector, a beta Messages API feature for remote Model Context Protocol (MCP) servers. It connects to multiple servers in a single request, and it can get images such as charts and screenshots from MCP tools. Each server needs a unique name and exactly one toolset referencing it. In the Python SDK:

```python
response = client.beta.messages.create(
    model="claude-opus-5-6",
    max_tokens=1000,
    messages=[{"role": "user", "content": "Why did site 7 underperform last week?"}],
    mcp_servers=[
        {"type": "url", "url": "https://monitoring.example.com/sse", "name": "monitoring"},
        {"type": "url", "url": "https://weather.example.com/sse", "name": "weather"},
    ],
    tools=[
        {"type": "mcp_toolset", "mcp_server_name": "monitoring"},
        {"type": "mcp_toolset", "mcp_server_name": "weather"},
    ],
    betas=["mcp-client-2025-11-20"],
)
```